**Decision guide: does this activity need a PIA?**

Step 0 of the pia-generation skill, part of the privacy-legal plugin in Anthropic's claude-for-legal repository, tells Claude how to decide whether a Privacy Impact Assessment (PIA) is needed. The questions below follow its logic.

**Is the house trigger met?** Claude checks the trigger criteria in the plugin's config CLAUDE.md. These criteria are the team's own answer.

**Does a law require an assessment?** Claude also researches the mandatory triggers now in force for every regime in the regulatory footprint. The skill names GDPR/UK GDPR triggers for a data protection impact assessment (DPIA), CCPA/CPRA risk-assessment triggers, data-protection assessment triggers in other US states, and sectoral regimes.

**Did the research come back thin?** If the configured legal research tool returns few or no results on a regime's assessment triggers or lawful-basis rules, the "No silent supplement" rule applies. Claude reports what was found and stops. It is told not to fill the gap from web search or model knowledge without asking, since a lawyer decides whether lower-confidence sources are acceptable.

**Is a strong indicator present?** Five features make a PIA worth doing even when it is not strictly mandatory:

- new technology, or a novel use of existing technology
- children's data
- combining datasets that weren't collected together
- data that could enable discrimination
- processing that users wouldn't expect

Claude is also told to research whether any of these independently triggers a mandatory assessment under the applicable regime.

**Is neither a statutory trigger nor the house trigger met?** In that case the skill gives Claude this reply: "Doesn't look like this needs a PIA. Here's a one-paragraph note for the file explaining why, in case anyone asks."